After an upgrade from Claude Fable 5 to Claude Fable 5.1, users of a genealogy agent began refreshing the page, sure it had frozen. The agent was still working through archive lookups; it just said nothing for minutes. When it finished, the reply described only the last record found, not the whole family line it had traced.

This is a known default of Claude Fable 5.1. During long tool-calling turns it writes fewer user-facing updates than Claude Fable 5, and the difference grows at higher effort levels and in longer tool chains. A many-step archive search at high effort is exactly that case.

The developer first confirms that the client receives progress updates, since they arrive as `thinking` blocks that are empty under the default `thinking.display` of `"omitted"`. Next comes removing prompt lines that suppress narration, and only then adding a request for updates and a standalone recap.